bash, zsh and Windows each have their own commands for storing `ANTHROPIC_API_KEY`, the variable that supplies a Claude Console API key to the Claude Platform `ant` CLI. In bash, append an export line to `~/.bashrc` and source the file:

```bash
echo 'export ANTHROPIC_API_KEY=sk-ant-api03-...' >> ~/.bashrc
source ~/.bashrc
```

zsh follows the same pattern with `~/.zshrc` in both lines. Windows uses `setx`, and the change applies only once a new terminal is opened:

```powershell
setx ANTHROPIC_API_KEY "sk-ant-api03-..."
```